**Q: How do I capture stderr output? TypeScript Agent SDK.**

Pass a callback in the `stderr` option of `query()`. Its type is `(data: string) => void`, so your function receives the stderr output as a string and returns nothing. The option is `undefined` by default, which means no callback is registered until you add one.

This example prints the output with a prefix:

```typescript
import { query } from "@anthropic-ai/claude-agent-sdk";

for await (const message of query({
  prompt: "Hello",
  options: {
    stderr: (data: string) => console.error("[stderr]", data),
  },
})) {
  console.log(message);
}
```

Replace the `console.error` call with your own logger if you want the text stored somewhere else.